Olivia owns a small tea company and has been describing her brand from memory each time she asks Claude for copy, then pasting the replies into documents one by one. The results drift, and the filing is tedious.

A working folder in Claude Cowork fixes both problems. She drags her references into one folder on her machine: the campaign brief, the brand guidelines, and two or three best-performing past pieces. Then she points Claude at it. A typical layout looks like this:

```
Content / Spring-Launch
  campaign-brief.docx
  brand-guidelines-2026.pdf
  top-performing-examples.docx
```

Claude reads from the folder, so every asset is written against her real references. It also writes every asset back there as a separate file, which leaves the blog post, landing page copy, emails and ads saved next to the documents they came from.